An operations director wants one number for what Claude costs in meetings. She groups spend by product, finds a meetings row, and is about to present it as the full figure.

That row is only part of it. In the Claude API's Get Cost By Dimension endpoint (`GET /v1/organizations/analytics/cost`, in beta, header `anthropic-beta: analytics-usage-cost-2026-08-24`), the `group.product` value `claude_meetings` covers work that Claude Meetings runs for the organization rather than for a user account. Two kinds of meeting cost land elsewhere:

- Some of that organization-level work is reported under `claude_code`, including work from before the organization's reports began to show `claude_meetings`.
- Other Claude Meetings usage, such as Claude using a member's connectors in a meeting, is reported as the member's own usage.

She can label the row as organization-run meeting work and note that older periods may show it under `claude_code`.